**Q: I assumed the Fingerprint MCP Server for Claude was strictly a developer tool. I'm on a fraud team and don't write code, so is it even meant for me?**

It is meant for you. The Fingerprint MCP Server, which links Claude to Fingerprint's device intelligence platform, names three audiences in its Claude marketplace listing: fraud analysts, developers and security teams. Developers are only one of those groups. Fingerprint's listing says the connector enables these people to investigate suspicious activity and understand traffic patterns more quickly. A fraud analyst would use it by asking Claude questions in plain language, such as "Who are my most suspicious visitors and why?", which is one of the prompts that the listing itself suggests.